**A 404 response to a file download**

Among the six error codes specific to downloading a file through the Claude API's beta Files API, just one is paired with HTTP 404; the rest, including `file_not_downloadable`, are paired with 400. The endpoint in question is Download File, `GET /v1/files/{file_id}/content`. General HTTP errors can occur there too, so a client checks `error.details.error_code` in the body to confirm the specific error. The code that goes with 404 is `file_expired`.